# Design note: what accumulates under `policy_mode: layered`

In a Claude apps gateway, `policy_mode: layered` in the `managed` block of `gateway.yaml` gives a user every policy that matches them, down to the first `match: {}` catch-all. Every gateway replica needs Claude Code v2.1.316 or later. A policy author should know which keys grow as a user joins more groups.

**Deny-lists and hook arrays** are summed over all matching policies. Membership in two groups brings the deny rules of both.

**`env`, `modelOverrides` and `skillOverrides`** merge entry by entry. When two policies set the same name, the one listed first supplies the value:

```yaml
managed:
  policy_mode: layered
  policies:
    - match: { groups: [team-a] }
      cli:
        env:
          ANTHROPIC_DEFAULT_OPUS_MODEL: claude-opus-4-8
        managedMcpServers: {}
    - match: { groups: [team-b] }
      cli:
        env:
          ANTHROPIC_DEFAULT_OPUS_MODEL: claude-opus-4-7
          ANTHROPIC_DEFAULT_SONNET_MODEL: claude-sonnet-4-6
```

A member of both teams gets `claude-opus-4-8` from `team-a` and `claude-sonnet-4-6` from `team-b`.

**`managedMcpServers`** adds up by server name from gateway v2.1.321. An upgrade can therefore hand users more MCP servers than before, along with the credentials in those servers' `headers`. Setting the key to `{}` in a policy's `cli` or `code` block, as `team-a` does, means that block takes no servers from the policies beneath it.

**`desktop` keys** other than `managedMcpServers` follow the merge rules for the base `desktop` block.

Layered mode also rejects certain settings, and the gateway refuses to start when it finds them. Two kinds among them are:

- A `!` negation pattern in a `Read` or `Edit` rule in `permissions.deny` or `permissions.ask`, in any policy, with no exemption for `match: {}`.
- A limit on hooks outside the catch-all, meaning `disableAllHooks`, `allowedHttpHookUrls` or `httpHookAllowedEnvVars` in a policy other than `match: {}`.